A model gateway, like resold API access, sits between end customers and Claude. The end customers send their own prompts, and Claude's responses are passed through to them. Claude Platform classifies offerings as promptable or non-promptable by what end customers can do, and it lists this kind of product as promptable. The listing describes the typical gateway or reseller, so a product that works differently is classified by what its own customers can do.